**Does the thread response include the agent's setup or only its ID?**

*I thought that retrieving a thread on Bedrock would just give me an agent ID. Does it say anything more about the agent?*

It gives much more than the ID. In the example response of Get Session Thread (Amazon Bedrock), `GET /anthropic/v1/sessions/{session_id}/threads/{thread_id}` in the Claude API's beta Managed Agents interface, `agent` is an object with ten fields: `id`, `description`, `mcp_servers`, `model`, `name`, `skills`, `system`, `tools`, `type` and `version`.

The sample agent is named `"Researcher"`, is described as `"A focused research subagent."`, has `type` set to `"agent"` and has `version` set to `1`. Its `mcp_servers` and `skills` arrays are empty, and `system` holds its instructions as text.